`client.leaveMeeting()` and `client.endMeeting()` are the two exit calls shown for the Zoom Meeting SDK in the Zoom plugin's Embed Meetings guide. The first lets a participant leave. The second ends the meeting and is restricted to the host. With Client View, the full-page web mode, a user who leaves is redirected to the `leaveUrl` that was specified in `init()`.

```javascript
// Leave meeting (participant)
client.leaveMeeting();

// End meeting (host only)
client.endMeeting();
```